**Code review: a retry loop that expects deltas to resume (Python SDK, Claude Managed Agents beta)**

The function below streams a reply preview from `event_delta` events and reopens the stream after a failure.

```python
text = ""
while True:
    try:
        with client.beta.sessions.events.stream(
            session.id, event_deltas=["agent.message"]
        ) as stream:
            for event in stream:
                if event.type == "event_delta":
                    text += event.delta.content.text
                elif event.type == "session.status_idle":
                    return text
    except Exception:
        continue
```

**Blocking: the retry assumes delivery picks up where it stopped.** Deltas go solely to the connection that opted in, for as long as it stays open. The new connection receives no replay, and missed deltas cannot be requested again. Thread streams behave the same way as this session-level stream.

**Blocking: nothing recovers what was emitted during the outage.** After a drop, reopen the stream and also list the event history at `GET /v1/sessions/{session_id}/events`. Buffered events from the disconnected period are in that history, among them the `agent.message` this preview was building toward.

**Blocking: `text` is returned as the answer.** Even on a healthy connection, previews are best effort. A loaded server might stop sending deltas for an event, leaving a contiguous opening portion of the reply and no more. The buffered `agent.message` still arrives whole.

**Requested change:** use deltas for display only, handle `agent.message`, and return the text of its `content` blocks, whether it came from the stream or from the history.